**Someone told me only the Opus models can click around webpages on Claude Platform on AWS. Is that true? I'd hoped to try Haiku.**

Haiku is covered. Claude Platform on AWS offers the browser use tool through the Messages API for eleven models across four families. Those are Claude Haiku 5.5; Claude Sonnet 5.6, Claude Sonnet 5.5, and Claude Sonnet 5; Claude Opus 5.6, Claude Opus 5.5, Claude Opus 5, and Claude Opus 4.8; and Claude Fable 5.2, Claude Fable 5.1, and Claude Fable 5.

With any of them, add this entry, with no `name`, to the request's `tools` array:

```json
{"type": "browser_toolset_20260801"}
```

Your application then runs Claude's browser calls against its own browser automation.